**Speedups that came with a catch**

A lever that is faster in isolation can still carry a tradeoff or rest on thin measurement. In one example Claude API agent, a shorter task came with a later first token (prefetch), and another time saving had been seen only on the baseline (bigger pages). Faster writing sometimes came with longer output (choosing a smaller model than Opus 5.5), speed cost a model-dependent amount of accuracy (lower effort), and a large Opus 5.5 speedup doubled the price (fast mode). The Claude Cookbook's latency optimization guide (November 2, 2026) labeled these five "needs testing" and tested them in combination.